An analyst at a wealth management firm hears that the advisors now use an AI tool on new prospects' statements. He wonders whether it writes the investment pitch too, and whether his part of the work has gone away.

For the prospect-intake skill in Anthropic's Claude for Financial Advisors plugin, the answer is no. The skill describes itself as the intake step and not the proposal. It does not produce the proposal, recommend an allocation or quote fees. What it gives the analyst is a detailed handoff drawn from the prospect's cleaned account files. The full investment proposal, meaning the proposed allocation, expected outcomes, fees and transition plan, is built by the firm's analysts from that handoff. This matches the plugin's README, which says Claude gathers, organizes, summarizes, compares and presents information while the advisor exercises judgment, makes the recommendation and gives the advice.